Before recommending a status-page plugin to two teams, an IT administrator checks what each person needs in place. One team keeps its code on GitHub. The other is a marketing group that works only from documents and a tracker.

The Project Artifact plugin has one stated requirement: the built-in Artifact tool, which needs a claude.ai login. That tool is how the plugin publishes its status page, so the requirement applies to both teams. The gh CLI, the command-line tool for GitHub, is optional. It is recommended for GitHub-based projects, where the plugin uses it to pull live PR status, CI check results and unresolved review threads. The administrator suggests it for the developers and skips it for the marketing group.